**Q: I asked Claude to compare ads from three brands, and none of them are in QuickDesign's library. Am I going to get three separate confirmation prompts?**

You should get just one. For a request that involves several brands, such as "compare X, Y, Z's ads", the QuickDesign skill tells Claude to surface all the brands missing from Spy Brands, QuickDesign's competitor ad library, in a single `AskUserQuestion` prompt with a multi-select. You then pick from that list instead of answering one prompt per brand. The confirmation itself can't be skipped, though. The skill tells Claude not to add multiple brands with `quickdesign spy add` in one turn without asking.